`slack_channel_set_up_environment_not_found` points at the environment setting of a setup request for a new Slack channel. The Claude Tag API (beta, Claude Enterprise organizations only) didn't find the environment and answered with status `404` and this message:

```text
settings.environment_id: names no environment the organization can use
```

The channel stays set up with nothing stored. Correct the environment setting, then change the channel's settings or send the setup request again.